**Making the public surface visible in review**

Reviewers of `anthropics/anthropic-sdk-python` need to see which names a package exposes, so CLAUDE.md rules out new star imports and asks for each public name to be imported explicitly. What users see decides what gets exported: any type used in a public signature is re-exported, while internal helpers stay out. A name can be exposed with the `from ._client import Foo as Foo` form or through an entry in `__all__`, and both styles exist in the SDK. The file where this happens is each package's `__init__.py`.